An associate general counsel at a medical device distributor is about to sign a breach notice and wants to know what remains open before it leaves the building.

The `/demand-draft` skill in Anthropic's litigation-legal plugin (claude-for-legal GitHub repository) writes a `checklist.md` file whose pre-send part lists eight items:

- The signer does a final read-through.
- All `[VERIFY]` flags, which mark unconfirmed facts, are resolved.
- All `[CITE]` placeholders are filled and run through a citator, if live law is cited.
- Privilege markings follow house style, without the work-product header on the outgoing version.
- Settlement-communication markers are present or absent as the intake specified, and the substance aligns with that posture.
- Internal copies are cleared per the intake's distribution list.
- An insurance tender is sent, if house practice requires it.
- Conflicts are confirmed, if not yet cleared.